A performance-minded frontend engineer notices that the road trip planner quickstart in anthropics/claude-quickstarts downloads the conversation again every time the live connection drops and comes back, and he is tempted to delete the extra request. That request has to stay. The Claude Managed Agent session event stream is a tail, not a replay, so reconnecting does not resend earlier events, and previews are never persisted. For that reason every EventSource connect or reconnect re-fetches the event log through `/api/session` before the app trusts the tail. The project's CLAUDE.md warns against the exact change he has in mind: do not "optimize" that fetch away, because "It is the entire resume story." The app has no database to fall back on; the session's event log is its state.